# The Runbook Skill in Anthropic's Operations Plugin

A runbook is a written, step-by-step procedure for a task that recurs. Anthropic's Operations plugin, published in the GitHub repository anthropics/knowledge-work-plugins, includes a skill that creates such a document or updates an existing one. The skill is defined in the file `operations/skills/runbook/SKILL.md`. The plugin is designed primarily for Cowork, Anthropic's agentic desktop application, and it also works in Claude Code.

A user starts the skill with the slash command `/runbook` and follows it with the name of the process or task. The skill's argument hint reads `<process or task name>`.

Four situations call for the skill. The first is documenting a task that on-call or ops staff need to run repeatably. The second is turning tribal knowledge, the know-how that people carry without writing it down, into exact step-by-step commands. The third is adding troubleshooting and rollback steps to a procedure that already exists, and the fourth is writing escalation paths for when things go wrong.

The result is a Markdown document with a fixed shape. It opens with a header that names the task and records its Owner (a team or person), its Frequency (daily, weekly, monthly or as needed), the Last Updated date and the Last Run date. Eight sections follow in this order:

1. Purpose
2. Prerequisites
3. Procedure
4. Verification
5. Troubleshooting
6. Rollback
7. Escalation
8. History

Purpose comes directly after the header and states what the runbook accomplishes and when to use it.